**Q: Experienced skill author here. I figured the clinical-trial-protocol-skill reads all its reference files up front and fans the protocol-writing steps out in parallel. Is that how it's built?**

It's built the opposite way on both counts. The clinical-trial-protocol-skill in anthropics/life-sciences uses lazy loading: it tells Claude to read a step's subskill file, the markdown instructions for that step, only when the step is about to execute. Reading files in advance or "to prepare" is ruled out. For example, `references/01-research-protocols.md` is read only when Step 1 needs to run. The stated reason is that pre-reading all subskills wastes context and memory. Steps also run sequentially, not in parallel, with protocol development Steps 2, 3 and 4 executed in order.